The SPIRE OIDC Discovery Provider, which publishes an OIDC discovery document and signing keys for a SPIRE trust domain, does not come with a default SPIRE install. You add it as its own service alongside SPIRE Server. Anthropic's Workload Identity Federation for the Claude API relies on it in `discovery` mode, where Anthropic reads the discovery document from a public URL, so the provider must be deployed and publicly reachable over HTTPS.